The classification recipe in the Claude Cookbook describes techniques that also apply to content moderation built on Claude. The reason is that moderation is itself a classification problem: each piece of user content is assigned a label, such as violating or not violating. A developer who has written a moderation prompt can use the recipe's techniques to determine how accurate the system is. It is located at https://platform.claude.com/cookbook/capabilities-classification-guide.